**My understanding is that an orchestrator with Claude Haiku 5.5 subagents gets you more quality per dollar than any single-model setup. Is that proven?**

No. On Anthropic's 134-task coding benchmark on Claude Managed Agents, the subagent setups were compared with a simpler alternative: sending some tasks to Claude Opus 5.5 at `low` effort and the rest to `medium`, in whatever share matches the subagent cost. At equal cost, Claude Opus 5.5 with Claude Haiku 5.5 subagents passed 1.1 percentage points more without a delegation prompt (interval: 1.2 fewer to 3.3 more) and 0.5 more with one (2.3 fewer to 3.2 more). Both intervals span zero, so neither setup sits above or below the mix. The mix itself is a straight line calculated between the `low` and `medium` results; Anthropic never ran it.